Calls, directions and views, broken out per location, are the Google Business Profile figures that one Claude marketplace plugin says it reports. A business with more than one location could use this to see those three measures for each place separately. The claim comes from the marketplace listing for Google Business Profile by Markifact, which attributes the reporting to Markifact's Google Business Profile MCP.